Code that once turned thinking off for simple prompts needs another approach on Claude Opus 5.5, Claude Sonnet 5.6 and Claude Opus 5.6. Those models keep thinking (Claude's internal reasoning) on at all times, and the Claude API rejects an attempt to disable it with a 400 error no matter which effort accompanies it. A token budget through `ThinkingConfigParamOfEnabled` gets a 400 too. What a Go developer can adjust is depth, and the Anthropic Go SDK setting for that is `Effort` under `OutputConfig`, set lower when less thinking is wanted.